**Under what circumstances is `HttpRequest.baseUrl()` null?**

*I got a null from it once in a test and have been wary ever since. Claude API Java SDK.*

That depends on your SDK version. In v2, code could build an `HttpRequest` without a base URL, and `baseUrl()` on that request returned `null`. That could come up with a hand-built request like one in a test, since the requests that the SDK builds itself already had a base URL.

In the release for API version `2026-10-21`, there is no such circumstance. The method still returns a `String`, and that string is never `null`. A request with no base URL can't be created anymore, because `build()` throws an `IllegalStateException` when the base URL is missing.